**Our release checklist flags anything in beta. Does that catch Claude's classifier refusals if we use the Messages API through a cloud provider?**

No. A classifier refusal is the HTTP 200 response with `stop_reason` set to `refusal` that comes back when a safety classifier declines a request. In the Messages API its status is Available, not beta, on Amazon Bedrock, Amazon Bedrock (bedrock-runtime), Claude Platform on AWS, Claude Models on Google Cloud (Anthropic managed and Google managed) and Microsoft Foundry (hosted on Anthropic or on Azure). What your checklist should record is the model, because each platform covers its own set. The Beta status belongs to classifier refusals in Managed Agents, a separate API.